A technical writer keeps finding that the internal guides describe behavior that engineers changed without telling anyone, and her colleagues have stopped trusting the pages. Brex's Product AI team tackled stale documentation with automation, as one of the best practices that developed while Claude Code spread across the company. The team implemented CI/CD checks, automated checks in the code integration and delivery pipeline, that verify when code changes might outdate documentation and then prompt updates. Anthropic's October 2025 article on Brex lists this practice as Automated Documentation. Hércules Gimenes, the team's Software Engineering Lead, stressed why it matters: "Having up-to-date documentation is something you can trust—it's so powerful."